**Buy a GTM stack or build with Claude Code: how OpusClip decided**

OpusClip faced a buy-or-build choice for its go-to-market (GTM) tooling. Anthropic's case study records the considerations that settled it.

**What would buying involve?** By September 2025, Franz-Josef Schrepf, Head of Enterprise Revenue and Partnerships, had drawn up a stack of five categories: revenue intelligence, sales engagement, data enrichment, signal providers and CRM middleware. The combined price would have reached six figures, rollout would have taken months, and vendors overlapped significantly.

**Was an alternative already in the company?** It was. Engineering used Claude Code, though the GTM side did not until Schrepf started experimenting with it in October.

**Does building suit the team's size?** GTM Engineer Blake Umlauf said it did: "Claude Code made more sense for us than buying more software. For a small team like ours, it lets us move quickly and build lightweight tools, creating workflows that fit the way we work."

**Does the tool respect existing code?** Umlauf reported that Claude Code read his existing scripts before writing new ones.

**Does it find something of value in real data?** This test tipped the decision. Among the call transcripts the team fed in, Claude Code surfaced one in which a customer had attempted a plan upgrade six times in two weeks, misrouted again and again by OpusClip's support chatbot. A $20K annual plan was signed that same day, and once the routing was fixed the channel produced more than $200K in additional pipeline.

**Can non-engineers maintain the result?** None of the ten people on the B2B revenue team had written production code six months before the case study. The team now builds and maintains its own call intelligence, renewal automation and customer dashboards.